Ticket counts for a community theater live in a database that only its Ruby app can reach. The app looks up the number when the agent asks, but the developer has no idea how to hand the answer over and considers pasting it into a chat message.

Claude Managed Agents has a dedicated event for this, `user.custom_tool_result`, which delivers the output of a custom tool (one the application runs itself). With the Ruby SDK's beta client:

```ruby
client.beta.sessions.events.send_(
  session.id,
  events: [{
    type: "user.custom_tool_result",
    custom_tool_use_id: "sevt_abc123",
    content: [{type: "text", text: "Friday: 18 seats left."}]
  }]
)
```

`custom_tool_use_id` is the id of the `agent.custom_tool_use` event that made the request. Look at that event's `evaluated_permission` first. A call marked `ask` has to be confirmed before the lookup runs, and a call marked `deny` gets neither a lookup nor a result.